**How do I tell whether my organization needs to act on the 30-day retention requirement for Claude Opus 5.6?**

That depends on which of three arrangements you have. On standard data retention, nothing changes. With Enterprise Frontier Safeguards ZDR (ZDR stands for zero data retention), you can use Claude Opus 5.6 under that arrangement. Any other ZDR arrangement is called Legacy ZDR, and that is the case requiring a check before you move traffic. Not every Legacy ZDR organization can use the model under it, and some need approval or must accept terms first. On the Claude API, requests that don't meet the requirement return a 400 error.